**One of our project tag keys only allows values from a fixed list. Which failures should my provisioning tool expect from it, and which ones need a human?**

Two `400` error codes in the Claude Admin API for project tags (beta) relate to that list.

- `tag_value_not_on_list`: the value isn't active on the key's list. If it was never there, add it. If it's archived, an owner has to restore it.
- `too_many_listed_tag_values`: the list has reached its limit on active values. An owner can archive values in claude.ai.

Your tool can therefore handle a missing value by adding it, while an archived value and a full list both go to an owner. Each code appears in `error.details.error_code`, and neither says which tag caused the error.